**`claude-science uninstall --purge` returns exit code 4 from my deployment tool and the app is still installed. Why?**

You're hitting the confirmation step added for version 0.1.73 and later of the now-closed Claude Science desktop app on Windows. In those versions, the purge command waits for someone to type `yes` unless you pass `--yes` or `--quiet`. When neither flag is present and there's no terminal to type into, it exits with code 4 and removes nothing, so even the program stays. This form skips the prompt:

```
claude-science uninstall --purge --yes
```

Run it only if you want the member's data permanently deleted. Versions before 0.1.73 reject `--yes` and remove nothing.